**My parser crashes on refusals that carry no credit token. What shapes should it handle?**

*Sometimes the key isn't there at all, and sometimes it has no value.*

Handle both, because they point to different causes in fallback credit, a beta feature of the Claude API. A missing field means you should send the `fallback-credit-2026-07-01` beta on the first request, the one that may be refused. A field that is present but `null` most commonly means that the request read nothing from the cache; that is the usual cause, and other conditions also decide whether a refusal gets a token. Your retry logic can treat the two alike: send the retry without a token. Log them separately, though, since the missing field is something you fix on the first request.